Flexible-grouping language is one of four elements that rule R5 requires in the math reference of Anthropic's `k12-lesson-differentiation` skill, and it belongs in the teacher plan. It ties tier assignments (below, at or above) to evidence from the specific lesson being taught. It also makes those assignments explicitly revisable after the formative check, which is a tiered exit ticket or mid-lesson prompt. The reference contrasts this with what the language must avoid: "Not static ability tracks."